**When to use progressive discovery in an MCP client**

Progressive discovery, in which a Model Context Protocol (MCP) host loads tool definitions into the model's context only as needed, is best used when those definitions take large parts of the context window. Clients should switch to it once the definitions occupy a significant part of the available window. It is not needed everywhere: for a small set of tools whose definitions use only a small part of the context window, loading all tools is fine.